Priya manages a small software company where the engineers, product managers and designers each keep their plans in different places. She wants one system where all three groups can plan and build together, and she would like it to work with AI agents as well as people.

Linear, listed among the agents and products in the Claude Marketplace, is aimed at that need. The listing files it as a "Product development system" and marks it "Powered by Claude." It describes Linear as the product development system for engineering, product, and design teams to plan and build software together. Its tagline, "The product development system for teams and agents," names both of the audiences Priya has in mind. The three team types in the description match the three groups at her company.